**Briefing: three areas where AI lets a startup act larger**

**Summary.** Anthropic's "The founder's playbook: Building an AI-native startup" identifies three areas in particular where AI helps a startup function like a much larger organization: research, agentic coding, and automating workflows for key business operations.

**1. Conversational intelligence and research.** AI serves as an expert the founder can consult at any time, and the playbook lists three uses:
- Deep research covers competitive analysis, market sizing and financial modeling.
- Document drafting covers pitch decks, case studies, investor memos, PRDs (product requirements documents) and contracts.
- A strategic thinking partner offers devil's advocate analysis, pre-mortems, scenario planning and roadmap optimization.

**2. Agentic coding.** The playbook's shorthand is "the engineer who's always available, never blocked." A founder describes in plain language what they want built, then directs AI to generate, test, debug and refactor a production-grade codebase at the speed and scale of a full engineering team. Previously, the playbook notes, a founder needed a technical co-founder, a contract dev shop or enough runway to hire engineers before any production code existed.

**3. Workflow automation.** Described as an "on-demand, automated ops team," this area addresses work outside strategic planning and product development that still has to get done. Scheduling, updating the CRM (customer relationship management system), pulling weekly reports, keeping documentation current, publishing content and tracking compliance requirements all belong here, and in a lean startup the load falls mainly on the founder. Recurring tasks can be configured to happen automatically, so that the CRM updates when a deal moves, a weekly report compiles itself and product documentation is updated in sync with product changes.